**Two of my teammates each claimed savings on the same style guide in our Claude API prompt: one by caching it, one by cutting it. Do both go in the total?**

No, those two savings are mutually exclusive. Both levers act on the same tokens. If you delete the inlined style guide, nothing remains to cache, and if you cache it, it is still in the prompt and billed at the model's cache-read rate on hits. Adding the two figures counts the same spend twice. The rule applies to any pair of Claude API cost levers that claim the same tokens. Each teammate's number can stand as a separate ceiling for ranking purposes, and the lower-ranked one is then reduced by the overlap.